The pre-signature checklist is Step 2 of the /signature-request skill in Anthropic's Legal Productivity Plugin. It has seven items to verify before a document is routed for signature:

```markdown
## Pre-Signature Checklist

- [ ] Document is in final, agreed form (no open redlines)
- [ ] All exhibits and schedules are attached
- [ ] Correct legal entity names on signature blocks
- [ ] Dates are correct or left blank for execution date
- [ ] Signature blocks match the authorized signers
- [ ] Any required internal approvals have been obtained
- [ ] Document has been reviewed by appropriate counsel
```

The skill is published in the GitHub repository anthropics/knowledge-work-plugins and does not provide legal advice.